# Rollout plan: replacing the server API key with single sign-on

A self-hosted Claude Managed Agents server can accept its server API key, tokens from OpenID Connect issuers, or tokens alone. This plan moves a deployment to tokens alone. Both settings involved, `auth.issuers` and `auth.refuse_server_api_key`, exist only in the YAML settings file and have no environment variables.

**Stage 1: add an issuer.** `auth.issuers` has no default. Every entry must have `name`, `issuer_url` and `audiences`, and should set `roles`, `default_role`, or both. Leave `auth.refuse_server_api_key` at its default, `false`, during this stage.

**Stage 2: choose the source of signing keys.** Normally the server fetches them over the network. With `jwks_file` set to the path of a JSON Web Key Set file, it reads them from that file and makes no contact with the issuer.

**Stage 3: set up terminal login.** Put the client ID of the login application in `login_client_id`, on one issuer only. `login_scopes` changes the requested scopes from the default `[openid]`, and it needs `login_client_id`.

**Stage 4: refuse the key.** First list the admin CLI commands your team runs that take the server API key, because all of them will fail afterward. Then set the flag:

```yaml
auth:
  refuse_server_api_key: true
  issuers:
    - name: workforce
      issuer_url: https://sso.example.com
      audiences:
        - managed-agents
      jwks_file: /etc/cma/workforce-jwks.json
      login_client_id: terminal-login-app
      roles:
        - group: agent-operators
          role: admin
```

The refusal covers every route. The value `true` requires at least one issuer, which is why this stage comes last.

Each stage edits the settings file, so restart the servers after each one and check that they started.